An owner of a Claude for Government organization who wants to turn a Claude product such as Claude Desktop on or off after going through guided setup can do so from the Config page. The switches there are the ones that the organization setup wizard presents in its **Products** step, which the wizard's step list labels **Optional**.